**Is there a "since" option for Claude Academy enrollments? I'd love to skip everything that hasn't changed since October 8.**

There is, under another name. On the Admin API's enrollments call, `updated_at[gte]` and `updated_at[gt]` each take a time to read from. Both need `order_by=updated_at`, and the time must carry a time zone:

```
GET /v1/organizations/academy/enrollments?order_by=updated_at&updated_at[gte]=2026-10-08T18:04:10Z
```

A bare date such as October 8 isn't enough, so give a full time like the one above, where `Z` is the zone. The lower bound isn't exact: these two filters can also return enrollments that last changed slightly before the time you pass. If your code needs a strict cutoff, compare each enrollment's `updated_at` against it yourself.